**I'm new to the Claude compliance feed and just saw an event mentioning an Apple Watch. What actually happened there?**

That is the `apple_watch_login_succeeded` activity, returned as an `AppleWatchLoginSucceeded` object by the Compliance API endpoint `GET /v1/compliance/activities`. It means a user's Apple Watch was signed in to Claude through the Claude app on their iPhone. The record has no watch-specific fields. It carries the common ones: `actor`, plus the optional `type`, `id`, `created_at`, `organization_id` and `organization_uuid`. To see only these sign-ins, pass `apple_watch_login_succeeded` in the `activity_types[]` query parameter.